**Q: I'm new to this plugin. What does Claude for Manufacturing look at first when it opens an existing model to adapt, and why might it stop right away?**

Step 1 of the procedure in `adapt-prior-model.md` only reads. It records the model's name, document reference and version number, its parameters and which of them drive geometry (per `parametric-check.md`), its bodies and sketches by name, and whether it has unsaved changes.

Unsaved changes are what halt the run. They mean someone has work open in the model, and the save-as that follows would carry that work into the new document. Claude is told to stop and ask the user to save or discard the changes themselves.